On Monday morning, a podcast network's script started getting `404` for the ad-server login that Claude uses from Slack. The script had the login's ID hard-coded, and months of automated key changes had never broken it.

The login is a credential in a Claude Tag Bundle, which holds credentials for outside services. An update through the Claude Tag API (beta, Claude Enterprise organizations only) keeps the credential's ID. When a person replaces the secret in claude.ai, however, the credential gets a new ID and the old one returns `404`. A colleague had done exactly that over the weekend.

Listing the Bundle's credentials finds the new ID. In Python, with the `read:claude_tag` scope on the Enterprise Admin API key:

```python
client = anthropic.Anthropic()

credentials = client.beta.organization.claude_tag.bundles.credentials.list(
    "capp_011CZkZjLP1cWxj5EtMmdgbq"
)

for credential in credentials:
    print(credential.id, credential.display_name)
```